An administrator at a software firm keeps a list of plugin sources that developers may not use with Claude Code. Some entries name a pattern for a host or a path. During a spot check on an old laptop, she finds that a source matching one of those patterns is not being stopped.

The list she maintains is the `blockedMarketplaces` managed setting, and the laptop's version is the first thing to check. Claude Code 2.1.119, released April 23, 2026, included a security fix so that `blockedMarketplaces` correctly enforced `hostPattern` and `pathPattern` entries.

She should run `claude --version` on the laptop and upgrade any installation older than 2.1.119. Since 2.1.117 (April 22, 2026), `blockedMarketplaces` had been enforced on plugin install, update, refresh and autoupdate.